**`auto` can result in no tool call**

The Claude API setting `tool_choice={"type": "auto"}` permits Claude to skip tools altogether, and without a well-written prompt the intended tool may never run. The Claude Cookbook "Tool choice" notebook (published May 15, 2024) showed this deliberately. It offered `claude-haiku-5-5` a `print_sentiment_scores` tool and a `calculator` tool, then sent only the tweet "Holy cow, I just made the most incredible meal!" The model did not call `print_sentiment_scores`. It replied conversationally and asked what the person had made.